Farah answers support tickets for a desktop AI agent, and one complaint keeps coming back: someone adds an instruction folder, nothing happens, and the app gives no hint why. She asks the engineers for a way to see what went wrong.

The folders are Agent Skills, each defined by a `SKILL.md` file that the client parses and validates. A client should record diagnostics from those steps so that they can be surfaced to the user, whether in a debug command, a log file or the UI.

Recording a problem is separate from refusing to load. The client shouldn't block loading on cosmetic issues, so a `name` that differs from its parent directory gets a warning and loads. A missing `description` or completely unparseable YAML gets a logged error and the skill is skipped. The engineers add a debug command that lists both kinds of message.